**Why a detached EFS bucket doesn't change status over time**

Waiting alone never changes the status of an Amazon S3 bucket that you have detached from all of its workspaces in Enterprise Frontier Safeguards (EFS), which is in beta on Claude Platform. Something has to be done to it: either the bucket is attached once more, or the record Anthropic holds for it, the External Storage, is deleted. From the final detach until one of those happens, the Admin API reports the customer-owned bucket with the status `draining`.